**Sample upgrade report: a document-processing package moved to `anthropic` Python SDK 1.x**

*Changed by substitution.* These edits replaced a removed name in imports and in every reference.

- The PDF loader annotated its blocks with `anthropic.types.beta.BetaBase64PDFBlockParam`. It now uses `anthropic.types.beta.BetaRequestDocumentBlockParam`, which is an identical type.
- The file-size guard imported `READ_MAX_BYTES` from `anthropic.lib.tools.agent_toolset`. The constant in that module is now `DEFAULT_MAX_FILE_BYTES`.
- The client factory's type hints now point at `httpx2`, the fork of `httpx` that 1.x uses for HTTP. `anthropic.Transport` became `httpx2.BaseTransport`, and `anthropic._types.AsyncTransport` became `httpx2.AsyncBaseTransport`. Both `anthropic.ProxiesTypes` and `anthropic._types.ProxiesDict` became `httpx2.Proxy`.

*Changed by moving an argument.* The extraction call passed a JSON-schema dict as `output_format=`, the 0.x form. On 1.x, `client.beta.messages.create()` receives the dict under `output_config`, at the `format` key:

```python
# 0.x
client.beta.messages.create(..., output_format={"type": "json_schema", "schema": Order.model_json_schema()})

# 1.x
client.beta.messages.create(..., output_config={"format": {"type": "json_schema", "schema": Order.model_json_schema()}})
```

*Not fixable by renaming.* One legacy module builds its prompts with `anthropic.HUMAN_PROMPT` and `anthropic.AI_PROMPT`. Version 1.x removed both, and unlike the other removed names above they have no replacement. No new import will repair that module, so its prompt-building code has to be rewritten.